`sources.reply_mode.slack_channel` and `sources.reply_mode.slack_parent_channel` are nested schemas of `anthropic_beta_claude_tag_slack_workspace`, the resource for a connected Slack workspace in the Anthropic Terraform provider (public beta). Each exposes a read-only String attribute called `slack_channel_id`. Under `slack_channel` the value is the channel's identifier, and under `slack_parent_channel` it is the parent channel's identifier. In both places the identifier begins with `slch_`.